`tools=[{**tool, "strict": True} for tool in tools]` is a Python expression that turns on strict tool use for each tool in a list. Paired with `tool_choice={"type": "auto"}` and a user message that names the tool, it steers Claude Sonnet 5.6, which can't be forced to call a tool:

```python
client.messages.create(
    model="claude-sonnet-5-6",
    max_tokens=1024,
    tools=[{**tool, "strict": True} for tool in tools],
    tool_choice={"type": "auto"},
    messages=[
        {
            "role": "user",
            "content": "What's the weather in Paris? Use the get_weather tool.",
        }
    ],
)
```

In your own request, set an effort level and leave room for thinking. Otherwise the response can stop before the tool call.